The Claude API has no memory of earlier messages, which matters as soon as a user refers back to something. Take Leo, a customer of an online clothing shop, who first describes a rain jacket that is a size too small and then asks, "Can I still return it?" If the shop's app passes only that latest question to the Claude API, Claude wouldn't know what "it" means. The jacket was named in an earlier message, and Claude sees that message only when the app sends it again.